Observing the requests that the Anthropic PHP SDK sends does not require creating trace records by hand around each call. The SDK produces a span, a trace record in OpenTelemetry terms, for every request that goes out. There is one prerequisite on the application's side, which is to register an OpenTelemetry tracer provider.